Searching the Workspaces page has turned up nothing for the solutions architect at a donor-management platform for nonprofits. He wants to hook the company's cloud storage up to Anthropic's safeguards program by hand, with no scripting.

The control is on a different page of the Claude Console. To connect a bucket for Enterprise Frontier Safeguards (EFS), he opens Data retention at platform.claude.com/data-controls/retention and selects **Organization** at the top. Under **Storage destinations**, he follows **Connect storage**.

He should do this with the cloud team, since part of the customer-owned storage setup happens in the company's cloud account. If the platform uses a customer-managed key, which is optional, he also creates and registers that key. The bucket must be able to receive Transcripts (readable copies of prompts and responses) and Safety Cases. These steps apply to Claude Platform; Amazon Bedrock has a separate procedure.